# The four local session 503s in the Compliance API

In the Compliance API on Claude Platform, local sessions are sessions that run on users' machines, while remote sessions run in the cloud. The local session endpoints can answer with HTTP 503 and the error type `overloaded_error` for four separate reasons. Most Compliance API errors are best identified by status code and `error.type`. These four share both values, which makes them one of the few cases where the message text is what separates one condition from another.

**Index unavailable.** "The local-sessions index is temporarily unavailable. Try again shortly." Load or a backend condition has briefly taken session listings out of reach. The condition is transient.

**Content unavailable.** "Captured content is temporarily unavailable. Try again shortly." The transcript content of a session cannot be returned at the moment. This one is usually transient, though an unusable customer-managed encryption key makes it persist. Both `Try again shortly.` bodies call for exponential backoff with the `page` cursor left where it was, since the failed request delivered no data.

**Retention not evaluable.** "The local-sessions index cannot currently evaluate retention overrides for this page. Try again later." A retention or data-handling setting covering at least one session in the requested range has not been evaluated yet. The retrieve and messages endpoints say `for this session` where the list wording says `for this page`. Load is not the cause: the condition follows from the data and settings of the organization that ran the session, and it can last an extended period. A walk through the pages should not be held open waiting for it.

**Tags unreadable.** A message beginning "The tags of one or more sessions can't be read right now." means the API cannot read a session's tags. Back off exponentially, wait no less than the seconds given in `retry-after`, and keep the same `page` value.